A Linux security team watching its endpoint detection and response (EDR) tool may not find analysis processes listed as normal children of the app that launched them. With the Claude Science desktop app, that's expected: its local sandbox puts the processes in their own PID (process ID) namespace, isolated from the host's process view. Claude Science is now in Claude, and the standalone app stopped being accessible on December 16, 2026 (January 8, 2027 for Enterprise).